A product designer at a company that makes programming tools is asked to sketch what her users' workday might look like years from now. She collects predictions from people who already lean heavily on AI.

One comes from Nicole Hedley, co-founder of Headstart, an AI-native software development company that uses Claude. In Anthropic's case study on Headstart, Hedley envisions a future where AI handles implementation details and humans focus on high-level problem solving and innovation. "I have this picture of the AI coding and people doing the fun stuff like having conversations, solving problems, and whiteboarding," she said.

Hedley also believes the development paradigm will shift, potentially eliminating traditional coding environments: "If the AI is truly coding, it doesn't need a coding editor, so what does that look like?" She offers this as a possibility and an open question.